Client code does not have to trim old messages itself once the Claude Messages API has summarized a conversation through threshold compaction (beta). It adds the whole response to the history and sends the next request:

```python
# Python: keep the full response content
messages.append({"role": "assistant", "content": response.content})
```

The API then discards the earlier content automatically and picks up from the summary. The boundary for what gets dropped is a piece of that appended response: everything prior to the `compaction` block is removed, so that block has to be included.